Prompts, and possibly credentials, can end up in an application's logs when the Anthropic Python SDK logs at its more detailed level. Prompts appear because request bodies are written out at that level. Any log produced this way should stay private. The setting responsible is the environment variable `ANTHROPIC_LOG` with the value `debug`. Its other value, `info`, logs a line for each request.